# Help desk briefing: new dialogs and views in Claude Desktop v1.40609.0

Users of third-party (3P) deployments could meet four unfamiliar screens after the 2026-08-27 release.

**A notice about deprecated configuration.** If the organization's configuration used a deprecated field, each user was to see a dismissible warning from September 10, 2026, and once more in the 24 hours before the field stopped being accepted. Its Details dialog named each field, the replacement, the cut-off date and what would change. Copy report placed a plain-text summary for administrators on the clipboard. Admins could hide the first showing with `disableConfigDeprecationWarnings`, but the final reminder still appeared. Standard deployments got the warning too if their device-management profile used such a field.

**A restart dialog.** When a served configuration change needed a restart, users could keep the previous configuration for the hours set in `relaunchEnforcementHours` (0 to 336, or 1 hour if unset; served configuration only). The dialog marked the deadline, and 2 minutes of inactivity triggered an automatic restart.

**A Vertex approval prompt.** Users who had configured their own bootstrap URL were asked once to approve the delivered `inferenceVertexProjectId`, and `inferenceVertexWorkforceUserProject` fell under the same rule. Declining quit the app. Values from device management, from a bootstrap URL it set, or from one covered by `trustBootstrapDelivery: true` never prompted.

**Gaps in the Usage chart.** Where the organization had turned on cost estimates, the chart could switch between tokens and estimated cost per day, or per week at 90 days. A gap meant that day had turns with no estimate, which were not drawn as $0.